The Lawtern plugin for Claude has two parts. One is a connector, itself named Lawtern, which connects to mcp.lawtern.com. The other is what the Polish-language marketplace listing calls a "pakiet skilli kancelaryjnych", a package of law-firm skills covering research, verification of entities, and the analysis and editing of contracts. According to that listing, answers are informational and are not legal advice.